**Asking a model to review generated code as structured JSON**

To have an AI model score a generated solution, give it a reviewer role, the task, the solution and the shape of the answer. That shape can be a JSON object with "strengths" (1-3 items), "weaknesses" (1-3 items), "reasoning" (a concise explanation) and "score" (1-10).

```python
eval_prompt = f"""
You are an expert code reviewer. Evaluate this AI-generated solution.

Task: {test_case["task"]}
Solution: {output}

Provide your evaluation as a structured JSON object with:
- "strengths": An array of 1-3 key strengths
- "weaknesses": An array of 1-3 key areas for improvement
- "reasoning": A concise explanation of your assessment
- "score": A number between 1-10
"""
```

This Python prompt is built inside `grade_by_model(test_case, output)`, the model grader from the Claude with Amazon Bedrock course on Claude Academy.